Aisha, a paralegal at a firm on a Claude Team plan, uploaded a contract-checklist plugin through her own Customize menu. She told the department to try it, and nobody else can find it.

Nothing is broken. A plugin uploaded through a member's Customize menu in Claude is installed for that member alone and isn't distributed to the organization.

If sharing is turned on for her organization, Aisha can share the plugin with specific colleagues or groups. That setting lives in Organization settings > Plugins & skills on the "Policy" tab. For firm-wide reach, an Owner or Primary Owner can upload the plugin to an organization plugin marketplace, the catalog that owners use to distribute plugins, by clicking "Add," then "Upload a plugin," and selecting "Add to an existing marketplace."